The work-along companion is the rollout plan that an admin fills in while taking Claude Academy's Claude Enterprise deployment course. It can be downloaded as an editable Word file or a fillable PDF, and it has one section per lesson, grouped under the five rollout decisions. Each lesson ends with the admin recording either the decision or the context to take to that decision's owner. At kickoff, the admin can walk stakeholders through it.